Suspecting that her account lacks some permission, a developer at a grocery-delivery group asks to be promoted. She wants an administrative credential at the company-wide level, but Claude Console offers only the regional organizations when she creates an Admin API key.

A promotion wouldn't change the list. A Claude Enterprise parent organization centralizes identity across its linked organizations and carries no workloads, and it does not appear in Claude Console at all. Console only ever shows the Claude Console organizations linked beneath the parent.

For calling the Compliance API, she picks between two key types. A Compliance Access Key, created in claude.ai by the primary owner or an organization owner, gives full access. A Console Admin API key, created by an organization admin while the Compliance API is enabled, gives access to the Activity Feed of organization events.